# Worked example: two fixes handed to Claude Code cloud sessions

Priya has two unrelated, well-defined jobs in a GitHub repository that is not checked out on her laptop: repair a failing date test and rename a confusing helper function. Claude Code cloud sessions fit both conditions, since the repository is cloned fresh each session and parallel tasks each get their own session and branch.

**Starting.** She opens claude.ai/code and submits each job as a separate session. The Claude mobile app, the Desktop app with **Cloud** selected, or `claude --cloud` in a terminal could have started them too.

**What each Anthropic-hosted session does:**

1. The repository is cloned to an Anthropic-managed VM, and the setup script runs if one is configured.
2. Internet access is set according to the access level of her cloud environment, the saved configuration for network access and session startup.
3. Claude analyzes the code, edits it, runs tests, and checks its work.
4. At a stopping point, Claude pushes its branch to GitHub.

Had her organization used a self-hosted environment, the clone and every later step would have run on its own runners, with network boundaries, setup, and push behavior configured by the operator.

**Stepping away.** Priya watches the first session briefly, sends one steering message, and closes her laptop. Both sessions continue, because cloud sessions keep running after a disconnect.

**Reviewing.** On the train she opens the mobile app and finds both sessions there. The rename diff looks right, so she creates a PR. On the date fix she leaves an inline comment and sends another message so Claude keeps going. Each follow-up happens inside that session's existing conversation.